**Q: My Azure admin says she "created the Foundry thing," so why can't I send requests to Claude yet? Is there another step?**

Probably, yes. Claude in Microsoft Foundry has two levels. The outer level is the Foundry resource, which holds your security and billing configuration. The inner level is the deployment, which is an instance of a model and the thing your API requests actually call. The order is fixed: the resource comes first, and then you create one or more Claude deployments inside it. If your admin created only the resource, you still need to deploy a Claude model into it, because that step is what makes the model available for API calls.